**Model fallback notice and autocompact-thrashing error in Claude Code 2.1.286**

The model fallback notice and the autocompact-thrashing error are two Claude Code messages that were made more informative in version 2.1.286, released September 30, 2026. Each was improved to state when a model fallback had dropped the session's context window from 1M tokens to 200K tokens.